Dependencies that `npm install` places on a developer's machine stay on that machine, even when Claude can also run code in Anthropic's sandboxed container during the same conversation. Nothing done in either place carries over to the other. This split appears whenever a Claude API application offers the bash tool, whose commands execute in the developer's local session, together with the code execution tool, which uses the container. Prompting Claude to tell the two environments apart is how developers deal with it.